An imported Code session that disappears shortly after its import into Claude Desktop on third-party (3P) may have had a last activity older than the configured retention period. Versions earlier than Claude Desktop 6.28899.6 can remove such a session even though the import was recent. The feature responsible is automatic deletion of idle sessions, which for Code sessions is turned on by `codeSessionRetentionDays`.